**New to mods here. We use Claude Code in VS Code through Google Vertex AI, and a teammate said mods can't draw in the chat panel on that kind of setup. Is that right?**

Your teammate's information predates Claude Code 2.1.304. That release, from October 19, 2026, added mod drawing in the VS Code chat panel for sessions on Amazon Bedrock, Google Vertex AI and Microsoft Foundry. It also covered sessions behind an LLM gateway and sessions with telemetry turned off. A Vertex AI session like yours is therefore among the setups where a mod's drawing can appear in the chat panel of the VS Code extension.